`verifySignature` is the function in the Zoom plugin's webhook server example (Anthropic's knowledge-work-plugins repository) that confirms a webhook request actually comes from Zoom. It reads two request headers, `x-zm-signature` and `x-zm-request-timestamp`. If either one is missing, it logs an error and returns false.

```javascript
const signature = req.headers['x-zm-signature'];
const timestamp = req.headers['x-zm-request-timestamp'];

if (!signature || !timestamp) {
  console.error('Missing signature headers');
  return false;
}
```